**`CLAUDE_CODE_IMAGE_THUMBNAILS`**

`CLAUDE_CODE_IMAGE_THUMBNAILS` is an environment variable that turns off image thumbnails in Claude Code when it is set to `0`. The thumbnails were added to the fullscreen transcript in version 2.1.353 (December 18, 2026) for the Ghostty and kitty terminals, except on third-party providers. A click on a thumbnail enlarges it.

```bash
export CLAUDE_CODE_IMAGE_THUMBNAILS=0
```